**I'm new to this. Doesn't the Brand Tone Skills - Automations.app plugin expect you to already have a style guide before any of it is useful?**

No, because one of its skills exists to make that guide. The brand-voice-guide-builder skill creates a practical brand voice and tone style guide, according to the plugin's listing in the Claude marketplace. It builds the guide from four inputs: approved examples, audience needs, positioning and editorial rules. The listing says to use brand-voice-guide-builder when a team or an AI assistant needs a reusable on-brand writing standard. A separate skill in Brand Tone Skills - Automations.app, brand-voice-agent-handoff, is the one that starts from an approved brand voice guide.